A crane-rental company's developer has finished the paperwork for an agent that logs every inspection report through a vendor's OAuth-protected MCP server. The credential is saved and the vendor has accepted the company's identifier. Now she is hunting for a session flag that switches secretless sign-in on.

There is no such flag. She is using a workload authorization grant (WAG), a beta feature of Claude Managed Agents available by request, which lets an agent call an MCP server as itself. Once the `wag` credential sits in a vault and its issuer URL is registered with the server's authorization server, she references that vault at session creation as she would any other vault.

Creating the credential doesn't contact the server, so she tests by sending the session a message that needs one of the server's tools and looking for an `agent.mcp_tool_result` event with the tool's output.